**Rehost and Replace in modernize-assess**

Rehost and Replace are two of the patterns that the code-modernization plugin's modernize-assess command can recommend. Rehost means moving the system as is, and Replace means buying or adopting a product. According to the command, neither changes code, so no build command applies, and Claude must say so and explain what the analysis is still good for. With Rehost, `map`, `harden` and the `preflight` build check show what the move must carry along. With Replace, `extract-rules` turns what the system does into the acceptance criteria a replacement is judged against.